A recruiter opens her inbox on Monday to find hundreds of applications for one popular role, and she wants to show her director that the flood is a wider problem and not a failure of her process. Elena Luneva, Chief Product Officer at the AI-powered recruiting platform Braintrust, described the same difficulty in Anthropic's case study of the company. In her words, "over 800 applicants might apply to a role, and only 10% are real." Luneva offered this to show the scope of the challenge Braintrust faced: efficiently matching quality candidates with opportunities when popular roles attract an overwhelming volume of applications. The numbers are her illustration of what might happen for a role. Braintrust uses Claude for features such as screening interviews and job descriptions.